**Q: `spend_limits.create()` doesn't exist, and neither does `update()`. Does the Anthropic Python SDK not let me write spend limits?**

It does, but the write method is called `set`. The beta resource `client.beta.organization.spend_limits` has four methods of its own:

- `set(**params)` sends POST /v1/organizations/spend_limits and returns `BetaSpendLimit`.
- `retrieve(spend_limit_id)` sends GET /v1/organizations/spend_limits/{spend_limit_id} and returns `BetaSpendLimit`.
- `list(**params)` sends GET /v1/organizations/spend_limits and returns `SyncPageCursor[BetaSpendLimit]`.
- `delete(spend_limit_id)` sends DELETE /v1/organizations/spend_limits/{spend_limit_id} and returns `SpendLimitDeleteResponse`.

```python
limit = client.beta.organization.spend_limits.retrieve(spend_limit_id)
client.beta.organization.spend_limits.delete(spend_limit_id)
```

Only `retrieve` and `delete` take a positional `spend_limit_id`; `set` posts to the collection path.